**We have both x86 and ARM hosts running self-hosted Claude Managed Agents under Docker Compose. Do I need two commands to list workflow runs?**

One command covers both, because it reads `uname -m` and picks the binary: `x86_64` maps to `linux_amd64` and `aarch64` to `linux_arm64`. Run it from the directory that holds `docker-compose.yml`:

```bash
docker compose exec cma-server sh -ec '
  case "$(uname -m)" in x86_64) plat=linux_amd64 ;; aarch64) plat=linux_arm64 ;; esac
  exec "/opt/cma-server/bin/$plat/cma-server" sched -config /etc/cma-server/config.yaml runs'
```

It lists the open runs of dynamic workflows (beta), the agent-written scripts that start many agents. Replace `runs` with `end-run <session-id> <run-id>` to end one run, or `end-run <session-id> --all` for a whole session's runs. Ended runs can't be resumed.